# Questions about resuming a reply by hand on an Anthropic TypeScript SDK message thread

These answers cover message threads (beta), created with `client.beta.messages.thread(...)`, with `resumption` enabled and the `resumption-2026-10-08` beta.

**How is a stopped reply resumed?**
Call `thread.send()` with no messages, and a reply that has a resumption token is resumed. If the stop happened in `thread.toolRunner()`, the method that runs the tool loop over the thread, call that method again instead.

**Does the resume reuse the stopped call's credentials?**
Yes. Its params and `headers` carry over, credentials included, unless you pass new ones, `update()` them or change them through a tool runner's `setMessagesParams()`.

**Can a single header be added for the resume?**
New `headers` replace all of the call's headers, so pass the complete set.

**What is left behind?**
`fallback_credit_token` and the call's other request options, such as `signal`.

**Can the resume use different params?**
Mostly not, because the API rejects a resume that changes most params.

**Why did `setMessagesParams()` not restore the thread's own value?**
It doesn't count a return to the thread's own value as a change, and it doesn't count an in-place edit either. Use `thread.update()` in both cases.

**Which tools run when a tool runner resumes the turn?**
The runner also runs the turn's earlier tool calls, which are not in the message it yields, and it does so even after a `break`. The exception is calls that were in the `deferredToolCalls` of an earlier runner on the same thread, as happens with `runToolsEagerly`. To pick the calls yourself, finish the turn with `thread.send()` and answer its calls in `thread.messages`.